**Which settings a vineyard's harvest agent needs to trade files**

A wine cooperative wants its agent to read harvest spreadsheets and return summaries. Its self-hosted Claude Managed Agents sandboxes run on Kubernetes. The `cma-filesync` image, for the container that copies files, is pushed, and all sandbox images are built with the release archive's scripts and `ant` version.

Two entries in each environment's sandbox values file remain. `sandbox.files.enabled` becomes `true`. `sandbox.workspace.size` must be high enough to hold a session's attached files, outputs and working directory.

From the archive's top directory, the operator then upgrades the sandbox chart once per environment:

```bash
helm upgrade cma kubernetes/chart --namespace cma -f cma-values.yaml --wait
```

The command takes that environment's own Helm release name, namespace, values files and any `--set` options. Sessions that already have a sandbox don't get copying, so testing calls for a new session. The Files API is in preview on self-hosted servers.